**Choosing imports for Claude API error handling in Java**

Before writing `catch` clauses around a Claude API call in Java, pick the failures to handle and import the matching classes from `com.anthropic.errors`. For a general fallback, the Anthropic Java SDK supplies the base class `AnthropicServiceException`.

| To handle | Import |
|---|---|
| Network failure | `AnthropicIoException` |
| 500 or higher | `InternalServerException` |
| 429 | `RateLimitException` |
| 422 | `UnprocessableEntityException` |
| 404 | `NotFoundException` |
| 403 | `PermissionDeniedException` |
| 401 | `UnauthorizedException` |
| 400 | `BadRequestException` |